The spend limit for risk detection in self-hosted Claude Managed Agents is $2,000 USD a day at list prices. Risk detection is the feature that runs checks on agent sessions and flags the risky ones. Visibility into cost depends on role: the `admin` role can see what a check cost, while the `developer` and `user` roles can't, although both are allowed to run a check.